Long-running agentic coding and knowledge work are examples of the complex projects that one Claude Platform model is built for. A workload on it that consumes two million input tokens and one million output tokens costs $28, since input runs $4 per million and output $20 per million. The model in question is Claude Opus 5.6, and its ID is `claude-opus-5-6`. Where zero data retention is in use, the data retention requirements should be reviewed ahead of adopting it.